# Decision guide: OpenTelemetry, the Compliance API, or both for Claude Cowork

Two tools give an organization visibility into Claude Cowork: OpenTelemetry (OTel) monitoring, available on Team and Enterprise plans, and the Compliance API.

**Choose OTel for a live event stream in your own tools.** It delivers structured Cowork events in real time to an existing SIEM or observability pipeline. It fits these needs:

- *Incident investigation and security monitoring.* The `prompt.id` attribute ties together all events caused by one user prompt, and each tool action is marked as approved by the user, rejected by the user, or initiated automatically under existing permissions.
- *Cost and performance analysis.* Every API request is reported with its model, token counts, estimated cost, duration, and any errors.
- *Access patterns.* Teams can follow tool and file access across the organization.
- *Dashboards and alerts.* The output works with any standard OTel collector. Typical targets include the observability platforms Datadog and Honeycomb, the SIEM platforms Splunk and Cribl, the log aggregation systems Loki and Elasticsearch, and the columnar store ClickHouse. A collector can be configured to send events to more than one.

**Choose the Compliance API for one audit trail across products.** Alongside Claude chats, it covers Cowork (via Claude, Claude Desktop, and Claude Mobile) and Claude Code (via CLI and Claude Desktop). Every session is attributable to an individual user.

**Run both when you have both needs.** An organization already using OTel can run the Compliance API in parallel. OTel coverage includes Cowork on web and mobile too, though sessions started there carry metadata only.